# Keep or replace: what survives an EFS storage setup failure

Customer-owned storage for Enterprise Frontier Safeguards (EFS, in beta) on Amazon S3 has several parts: the storage destination (the Claude Console's entry for your bucket), the bucket name, and the AWS resources built from the setup file in the **Connect storage** dialog. Each failure costs a different subset.

| Situation | Storage destination | Bucket name | Action |
| --- | --- | --- | --- |
| First Terraform apply fails partway | Keep | Keep | Repeat the same apply to create what's missing |
| Terraform finds the bucket in your own AWS account from an earlier apply | Keep | Keep | Restore the folder's state or run `terraform import` |
| Name held by another AWS account (Terraform) | Delete | Replace | Nothing was created and reapplying doesn't help; use the dialog's commands for the new destination |
| Name taken (CloudFormation) | Delete | Replace | Delete the failed stack too |
| AWS account ID or region entered doesn't match the deployment | Delete to change either | No new name called for | Connect a new destination |
| Setup file copied from somewhere other than the dialog | Delete | Replace | Deploy the file that the dialog gives you |

The last two rows surface as a **Test setup** failure whose first message begins "Anthropic could not assume the verify role". They apply when the IAM roles don't have fixed names such as `anthropic-efs-ingest`, or when the bucket has passed the test before. In those cases, also confirm that the setup in AWS actually completed with the dialog's file or values. A copied file is a problem because it can create roles under other names, and the test can't find them.